**Specification: what the callback handler stores after a second approval**

**Scope.** This spec covers an app that uses Linked billing, the Claude Platform beta that lets an operator bill Claude API requests to a customer's Claude organization. A *connection* ties that organization to one of the operator's user profiles. The *code exchange* is the back end's trade of the approval code at `auth.claude.com`.

**Trigger.** The handler treats an approval as a repeat when the app sent the customer to approve for a profile that has a connection already.

**Inputs.** The handler needs the scopes of the current connection and the scopes of the new approval, since the exchange's outcome depends on both.

**Required behavior.**

| Current scopes | Newly approved | Exchange outcome | Handler action |
| --- | --- | --- | --- |
| `billing:attribution` | The same | Connection ID unchanged, fresh access token | Overwrite the access token |
| `billing:attribution offline_access` | The same | `invalid_grant`, connection untouched | Keep the stored connection |
| Either | Different scopes | Earlier connection and its OAuth tokens end, and a new connection gets a new ID | Overwrite the ID and the OAuth tokens |

**Notes for implementers.**

- The handler must not mark a customer as disconnected in the second row. The error leaves the connection exactly as it was. If the app needs new OAuth tokens for it, the route is to unlink the customer and have them link again.
- That unlink-and-relink path serves one more repeat-approval case. When a scope-change exchange fails with a 5xx response, the app sends the customer to approve again with the new scopes, and an `invalid_grant` from that next exchange also calls for unlinking and relinking.
- Behavior can change during the beta, so keep these rules in one module.